**Twenty problems or two hundred?**

Two colleagues on a conference-venue research tool argue in a pull request. One says Anthropic tested Claude on 200 WideSearch problems; the other is sure it was 20.

Each is describing a real run. WideSearch is a benchmark of broad web-research tasks graded on a many-row table, and Anthropic's cost-and-intelligence guide uses two separate runs of it:

- 200 problems, 3 runs per configuration, on August 1 to 2, 2026.
- 20 problems, 3 runs per problem, on August 3 to 4, 2026. This one supplies the cost-concentration chart.

The fix is to name the run behind each claim. When the pull request points to the cost-concentration chart, it should cite the 20-problem run and its dates, and it should not borrow the 200-problem count to make that chart sound larger.